Not every idle event ends a Claude Managed Agents stream loop. A session can go idle because tool calls are paused and need the client's answer. In that case the client keeps streaming and responds to each call when that call's own event arrives. The stop reason that identifies this state is `requires_action`, and other idle stop reasons let the loop exit. With the Anthropic Java SDK, version 3.3.0 or later for direct iteration:

```java
try (var stream = client.beta().sessions().events().streamStreaming(session.id())) {
    for (var event : stream) {
        if (event.isSessionStatusIdle()) {
            if (!event.asSessionStatusIdle().stopReason().isRequiresAction()) break;
        }
    }
}
```